`model`, read from the last response of a Claude refusal retry loop, identifies the model that answered. Take a Python loop that tries `claude-haiku-5-5` and then `claude-sonnet-5-5`, and ends with:

```python
print(response.model, response.stop_reason)
```

If the first model refuses and the second replies, the output is `claude-sonnet-5-5 end_turn`. Store that model value alongside the conversation, and use it when sending the conversation's later turns to the Claude API.